Settings → Cowork → Preferred browser is where a user chooses, at any time, between two browsing options. The starting default depends on history: existing users of the Claude in Chrome extension stay with it, while newcomers to browser use get the other option. That option requires nothing to be installed and is kept fully apart from the person's own browsing. It is the built-in browser that now comes with Claude Cowork.